**Q: After compaction runs on a Claude API conversation, can my agent still quote what was said earlier or recall the exact figures it found?**

Don't count on it. Compaction replaces earlier messages with a summary, and that summary keeps the agent's goals, key decisions, facts and major discoveries. It does not preserve the specific sequence of actions or the exact wording of earlier turns, and specific numbers may be dropped as well. What the summary retains depends on your compaction prompt, meaning the instructions given to the summarizer. If certain figures must survive, such as measurements that a research agent will need for its final report, the compaction prompt is the place to ask for them.